**Q: So I switched thinking on for the first time and started listing what could come back from the Claude API, so that my TypeScript types are complete. I have an ordinary thinking block. Am I done with the thinking side?**

One more belongs on the list: the redacted thinking block. When thinking is used, a Claude API response can contain thinking blocks, and it can also contain redacted thinking blocks, which are a second kind of block. Types that model only the first kind are incomplete.

Give each kind its own case in your types and in any code that walks through the response. Anthropic's thinking blocks reference covers both kinds together, including their summaries and signatures, how they stream, and how to send them back, so take the exact shapes from there.